**Troubleshooting: getting started with Claude Code**

These entries cover common points of confusion when first using Claude Code, Anthropic's coding assistant.

**"I ran `claude` and it asked me to log in."**
This is expected. The first time the `claude` command runs, Claude Code prompts for a login to your Anthropic account. Complete the login, and Claude is then available in your terminal.

**"I installed it. Is there more to do?"**
Installation is the first of two setup steps. The second is to open a terminal and start the program, which is also where the login happens:

```
claude
```

**"I typed `claude` but haven't installed anything."**
The steps go in order. Install Claude Code first by following Step 1 of the Claude Code quickstart, then run the command. More detailed instructions are in the full setup guide at docs.anthropic.com.

**"I don't want to work in a terminal at all."**
A terminal is not the only way in. Open the Claude desktop app and go to its Code tab, where Claude Code is included.

**"I can't use Claude Code in the desktop app."**
Check your plan. The Code tab of the Claude desktop app includes Claude Code on a Pro, Max, Ultra, Team or Enterprise plan, so confirm that your account has one of these five.